**I always open Cowork from the desktop app precisely so the work stays on my machine. A colleague says that's not how it works. What should I use for a local-only task?**

Use Claude Code in the Claude Desktop app. That's the option for new tasks that run only on your computer. Your colleague is right if chat and Cowork are combined for you, which is the case when the message box has no separate Chat and Cowork options. There, a task started in a conversation runs in the cloud on every device, desktop included, and Pro, Max, and Ultra plans offer no setting to change that. Earlier Cowork tasks that ran on your computer remain there for you to finish.